**Q: I heard Anthropic has a security scanning service for open-source maintainers. When did that come out, and what is it called?**

It is called OSS Scanner, and Anthropic announced on Oct 8, 2026 that it was available for open-source projects. OSS Scanner is an opt-in service aimed at open-source maintainers, so a project takes part only if it chooses to join. Once enrolled, an eligible project is scanned for vulnerabilities by Anthropic's strongest models, including Claude Mythos, at no cost. The announcement appeared in the claude.com changelog under the title "OSS Scanner is now available for open-source projects."